`identifier_Contains` is the first fallback in the `tres-tx-story` skill of the TRES Finance plugin for Claude Code. The skill normally looks a transaction up by passing its full hash as `identifier`. When that lookup returns 0 results, Claude is told to retry with `identifier_Contains`, supplying the last 20 characters of the hash. If the result is still empty, Claude strips the `0x` prefix and tries again, since hashes on some chains may be stored without it.